Texting new leads within minutes and ranking who to call first are two jobs that a Claude marketplace listing claims for a real estate plugin. The same listing says the plugin can also find contacts, update them, and add notes and tasks. All of these claims belong to Zapier for Real Estate, which is aimed at agents, teams and brokerages.